A ski resort's PHP site drafts daily snow reports with Claude on Amazon Bedrock. The developer has read that the SDK can automatically resend declined requests to a second model, and she cannot get it working with her client.

`RefusalFallbackMiddleware` retries `->beta->messages` calls. Through at least version 1.22.0 of the Anthropic PHP SDK, `MantleClient` (Amazon Bedrock) and `Foundry\Client` (Microsoft Foundry) have no `->beta`. Code on either client therefore implements its own retry after a refusal, by checking `stopReason`:

```php
use Anthropic\Bedrock\MantleClient;

$client = new MantleClient(awsRegion: 'us-east-1');

$message = $client->messages->create(
    model: 'anthropic.claude-opus-5-5',
    maxTokens: 16000,
    messages: $messages,
);

if ($message->stopReason === 'refusal') {
    $message = $client->messages->create(
        model: $backupModelId,
        maxTokens: 16000,
        messages: $messages,
    );
}
```

Bedrock model IDs take the `anthropic.` prefix, so `$backupModelId` needs it as well. Claude Fable 5.2 is not available on `MantleClient`.